`getSessionParticipants(sessionId)`, from the Zoom plugin's minutes-calculation guide in anthropics/knowledge-work-plugins, calls `GET https://api.zoom.us/v2/videosdk/sessions/{sessionId}/participants` with `page_size` 300. For each participant it turns `join_time` and `leave_time` into JavaScript `Date` objects, divides their difference by 1000 and then 60, and rounds to two decimals. The rounded durations are summed into the session's participant-minutes, the unit in which the guide says Video SDK is billed.

```javascript
const participants = response.data.participants.map(p => {
  const joinTime = new Date(p.join_time);
  const leaveTime = new Date(p.leave_time);
  const durationMinutes = (leaveTime - joinTime) / 1000 / 60;
  
  return {
    name: p.user_name,
    joinTime: p.join_time,
    leaveTime: p.leave_time,
    durationMinutes: Math.round(durationMinutes * 100) / 100
  };
});

const totalParticipantMinutes = participants.reduce(
  (sum, p) => sum + p.durationMinutes, 0
);
```